Listing a session's events with `GET /v1/sessions/{id}/events` is how a Claude Managed Agents (beta) client reads events that its live stream never delivered. One case arises when the client posts a message first and connects to the Server-Sent Events stream second. Whatever the session emitted before the connection opened, including fast status transitions, does not arrive on that stream, however long the client waits. Those events remain readable through the list. The Python SDK call is:

```python
history = client.beta.sessions.events.list(
    session_id=session_id,
)
```